# Decision guide: which controls still apply in Claude Code auto mode?

In auto mode, Claude Code has a classifier model review actions instead of prompting you. Some settings you might reach for stop working there.

**You want to pre-approve shell commands.** Write narrow rules such as `Bash(npm test)`, which stay in effect. Entering auto mode drops broad allow rules that grant arbitrary code execution, including `Bash(*)`, `PowerShell(*)`, `Bash(python*)`, `Bash(timeout *)`, `Bash(* --version)`, some wildcarded paths like `PowerShell(C:\tools\x.exe *)`, and package-manager run commands. They are restored on exit.

**You want to pre-approve `Monitor`.** Its allow rules are dropped, since Monitor commands run through the shell. Versions before v2.1.236 kept them, letting a whole-tool rule approve those commands unreviewed.

**You want a subagent to run under different permissions.** `Agent` allow rules are dropped, and `permissionMode` in the subagent's frontmatter is ignored. A subagent started with the Agent tool has its task description evaluated before it starts, so a dangerous-looking task is blocked. Its actions then follow the parent's decision order and rules, and its work and report are reviewed before the parent reads the report, unless it is an agent team teammate.

**You want lighter review of web lookups.** Cover every URL in the `web-fetch` subagent's task with `WebFetch(domain:...)` allow rules or the preapproved domains. Claude Code can then skip the spawn-time and per-action checks and start it in `dontAsk` mode, where other fetches needing approval are denied. The report review remains.

**You use Code Mode.** The classifier reviews Claude's code once before it runs, not the tool calls within it. Use `deny` rules to block calls and `ask` rules to require prompts, but Claude can run Bash commands in forms the rules don't match.